"Active (legacy)" is the lifecycle status that Anthropic assigns to Claude Opus 4.7, a model that is still available but is no longer the current Opus model. Two dates accompany that status. The model was released on April 16, 2026, and its retirement will come no sooner than April 16, 2027. The second date is the earliest possible retirement, one year after release, and it is not an announcement that the model ends on that day.